**Does the Grafana (self-hosted) plugin ship with anything besides the server itself, like setup guidance?**

It does. Alongside the Grafana server that runs on your computer, the Grafana (self-hosted) plugin for Claude Code includes `grafana-mcp-tools`. That component is about installing, configuring and using the Grafana MCP server, also called `mcp-grafana`, effectively. Its topics include setup via Docker or via a binary, environment variables, CLI flags, choosing tools, RBAC (role-based access control) and best practices. Although `grafana-mcp-tools` covers binary setup, the plugin itself requires Docker and runs the official `grafana/mcp-grafana` image.